**When the fallback model for Claude Fable 5 is unreachable**

Configuring `fallbacks`, the beta Messages API parameter for automatic retries, does not rule out a refusal from Claude Fable 5. Suppose a classifier blocks the turn while the fallback model, Opus 4.8, is overloaded or has an exhausted rate limit. The API cannot run the retry, so the response has `stop_reason: "refusal"`. The caller can then send the request straight to the fallback model, whose canonical ID (for example `"claude-opus-4-8"`) is supplied in `stop_details.recommended_model`.